An events company is building a quiz app for Windows on top of live video. The host's program must send small signals such as "next question" to players' programs, and some guests will only have an ordinary telephone.

The samples guide in the Zoom plugin for Claude groups three Zoom Video SDK Windows samples under communication. VSDK_CommandChannel covers custom messaging: it sends and receives custom commands, and the guide notes 60 messages per second beside it. That sample fits the quiz signals.

The other two deal with PSTN, meaning regular phone calls. VSDK_CallIn shows phone dial-in support, for the guest who calls in to the session. VSDK_Callout shows phone dial-out support, for calls placed out to a phone. The names differ in capitalization: `VSDK_CallIn` has a capital I, and `VSDK_Callout` has a lowercase o.